Turning a feature such as Claude Code or web search on or off for an entire Claude Enterprise organization takes an Owner or Primary Owner. A member who received admin permissions from a custom role doesn't get that control through them, since the switch is handled apart from those permissions. These organization-wide switches are the organization-level capability settings, one of the areas that admin permissions don't cover.